**Desktop control with Claude in Python: which class?**

Subclass `BetaAbstractComputerToolset20260801`. It is the base class of the computer toolset in the Anthropic Python SDK, which lets Claude drive a desktop, and it has an async twin for asynchronous code. For a real web browser the SDK has a separate browser toolset, built on `BetaAbstractBrowserToolset20260801`.

If you use the SDK's tool runner, `client.beta.messages.tool_runner()`, which executes Claude's tool calls in a loop, supply the computer toolset when you create the runner. Runnable toolsets can't be added or removed later through `runner.add_tools()` or `runner.remove_tools()`. Errors have a limit too: from a computer toolset, only the text blocks of a raised `ToolError` are sent to the model.